Listing, reading, searching, editing and writing are the verbs in the names of six documentation tools that one Claude plugin provides. In alphabetical order they are `edit_documentation_file`, `list_doc_collections`, `list_documentation_files`, `read_documentation_file`, `search_documentation` and `write_documentation_file`. The plugin that supplies them is Promptless, whose Claude marketplace listing says Claude can search across every page and read and edit content directly once it is connected.